**Q: Okay, so I've got a loom file from velocyto, but all my processed data lives in a separate h5ad. How do I load things and get them into one object for veloVI?**

The veloVI workflow in the scvi-tools skill (bio-research plugin, Anthropic's knowledge-work-plugins repository) loads velocyto output with scVelo's `scv.read("velocyto_output.loom")` and kb-python output with Scanpy's `sc.read_h5ad("adata.h5ad")`. The counts sit in the AnnData object's layers, at `adata.layers["spliced"]` and `adata.layers["unspliced"]`.

For your case, with a separate loom file and processed h5ad, read both and merge the velocity data into the processed object with `scv.utils.merge`:

```python
import scvelo as scv
import scanpy as sc

ldata = scv.read("velocyto.loom")
adata = sc.read_h5ad("processed.h5ad")

adata = scv.utils.merge(adata, ldata)
```

To see which layers are present, print `list(adata.layers.keys())`.